A skill in Claude is a saved set of instructions for one task. An HR team's onboarding checklist is a typical example. To run a skill, type / in a chat followed by the skill's name; a skill called first-week-plan, for instance, is run like this:

```
/first-week-plan
```

Skills suit routine requests, such as a plan for each new hire or a quarterly survey readout.